**Q: 40-page PDF contract. How does the Small Business plugin's contract-review skill have Claude get through all of it?**

In chunks. Anthropic's contract-review skill tells Claude always to read the full document and to use the `pages` parameter, which selects a range of pages, to split large PDFs into parts. For a 40-page agreement, the skill's gotchas file gives this example:

```
Read the PDF in chunks: pages 1–10, 11–20, 21–40. Analyze all chunks before
producing the summary.
```

The order matters: the summary comes only after every chunk has been analyzed. The file's reason is that contracts over 20–30 pages often keep their most dangerous terms in exhibits, schedules or "Order Forms" at the back.